When a monitoring system raises an alert, the payload has to reach an agent somehow. A developer using Claude Managed Agents can handle this on their own back end, which accepts the alert payload and passes it into a newly started session (one agent run) in the form of a tool result. The back-end piece doing this job is called a custom tool.